An adapter that converts run data into a hillclimb `state.json` (claude-api skill, schema v2) owes three things for each eval row: an identifier string, the prompt string, and outcomes grouped by variant id. It may add a split of `"train"`, `"val"` or `"test"`, a string array of tags, a free-form object and a list of input artifacts. Together these form the `Example` type, with `id`, `prompt` and `results` required and `split`, `tags`, `meta` and `attachments` optional.

```json
{
  "id": "sum-03",
  "prompt": "Summarize the meeting notes.",
  "split": "val",
  "tags": ["summaries"],
  "results": { "baseline": [] }
}
```